Three conditions have to hold together for a workspace's retained data to stay at its earlier level while its move to your own bucket takes effect under the Enterprise Frontier Safeguards (EFS) beta. The workspace is an existing one on Claude Platform, the bucket is its first, and it's on Legacy Zero Data Retention (ZDR). Then Anthropic keeps no more of its data in the interim than Legacy ZDR would. Outside that case, Sealed Safety Data from the interim might be written to Anthropic-managed storage instead of the customer-owned bucket.